Kenji's log collector sorts lines by reading a level from a JSON field. The plain-text lines from his company's gateway for Claude Code have no such field, so he maintains a fragile pattern that guesses the level from the text.

Claude apps gateway can write its operational log, the lines for boot, warnings, and upstream errors, as JSON instead. Kenji sets this in the gateway's environment, which requires Claude Code v2.1.319 or later on the gateway server:

```bash
CLAUDE_GATEWAY_LOG_FORMAT=json
```

Each operational log line then becomes one object with three fields, `severity`, `time`, and `message`:

```json
{"severity":"INFO","time":"2026-11-04T17:03:21.512Z","message":"claude gateway listening on http://0.0.0.0:8080"}
```

His collector can read the level from `severity`, and the text pattern is no longer needed for these lines.